Tempted to loosen an IAM role so that the denials stop, an engineer for a garden centre's plant-care chatbot pauses to ask whether the denials are a fault at all.

Often they aren't. The company uses an Amazon S3 bucket as customer-owned storage with Enterprise Frontier Safeguards (beta). **Test setup** and the check that Anthropic runs once a day send requests in which the external ID or the source identity, a value naming the kind of work, is missing or wrong. The roles must refuse such requests, so those refusals are expected and the roles should go on refusing them.

One pattern does deserve attention. If a role refuses a request that has the company's external ID and a source identity that the role accepts, the refusal isn't expected. It might mean that an AWS organization policy blocks Anthropic.